**Thinking has its own separate allowance, doesn't it? I set `MaxTokens` in our Go service to fit the reply and nothing more.**

That limit covers both parts. In the Claude Messages API, `max_tokens` is a hard ceiling on total output, meaning thinking plus response text. It is spelled `MaxTokens` in Go and C#, and `maxTokens` in Java and PHP.

Higher effort levels spend more tokens, so the limit has to grow with them. Set a large value at `high` and above on Claude Fable 5.1, at `high` and `xhigh` on Claude Fable 5, and at `xhigh` or `max` on Claude Opus 5.5. Both Fable models default to `high`, so a request to them with no effort setting already needs the larger limit.